**Can I send a draft response and revise it?**

*We're halfway through investigating a Safety Case. I'd like to submit `no_violation` now as a placeholder and update it once the review is finished. Does that work?*

It doesn't. Responding to a Safety Case closes it, and you can't change the response afterward, so your placeholder would stand as the final answer. If you later sent a different valid response through the beta Safety Cases API, you'd get a 400 error with `error.details.error_code` set to `case_closed`. Finish the investigation first, settle on the determination and any policy categories, and then send a single request. The deadline for that request is 7 calendar days from the Safety Case's `created_at`.